`connector_tools_default_always_allow` is a Boolean in the effective organization settings that the Compliance API returns from `GET /v1/compliance/organizations/{organization_id}/settings`. It reports whether members can choose "Always allow" for a connector tool. A false value does not mean that every tool call is approved first, because connector tools can still run without approval in some places, such as scheduled tasks. Some organizations have no admin switch for it. For Cowork and cloud sessions, `cowork_mcp_always_allow_enabled` is also relevant.